At a property management company, an operations manager named Lucía plans to tidy up Claude's Microsoft permissions ahead of December. She intends to block one tool today, save, and think about the others next week, expecting them to stay as they are in the meantime.

Saving does more than she expects. According to Anthropic's Claude changelog, saving Microsoft 365 write tool settings in Connectors applies at once. The tools left unblocked turn on, and members' earlier "Always allow" choices can take effect, so Claude may stop asking before it uses those tools. That is separate from the gradual rollout starting December 9, in which off-by-default, unblocked write tools turn on with "Always ask" for eligible Team and Enterprise organizations that first added the connector before November 9. To keep a tool off, Lucía needs to block it before she saves. Anthropic points to the Help Center for more details.